`USE_BUILTIN_RIPGREP` is the variable that tells Claude Code whether to use its bundled `ripgrep` binary. Setting it to `0` makes Claude Code use the `ripgrep` installed on your system instead. It is the second half of a two-step fix for cases where the Search tool or `@file` mentions find no files because the bundled binary won't run. First install your platform's `ripgrep` package, then set the variable to `0`.